**Q: New to this. What has to be running before I try `make demo` in Anthropic's claude-quickstarts `openshell-policy/` folder?**

Once the keys are signed and the resources applied, prepare the gateway and images:

```
make openshell-settings && make image
```

The first target sets the OpenShell gateway to have proposals on and auto-approval off. The second builds the `openshell/` demo's image and then this demo's image on top of it. After that, open three terminals and leave `make dispatcher`, `make reviewer` and `make audit` running in them. A healthy dispatcher's output ends with `polling env=env_...`, while the reviewer and the audit collector each print one line and wait. If `make demo` stops at `no audit log for sesn_...`, then `make audit` is either not running or not pointed at this gateway.